**Q: I've got front and side photos of the same sneaker. My understanding is that with QuickDesign I should hand over both instead of describing the side view in the prompt. Correct?**

Correct. The `quickdesign` skill instructs Claude to pass every relevant photo as a separate reference, and it calls describing the second angle in prose a regression. Both `nano-banana-2`, the image edit model, and Seedance 2.0 R2V, the reference-to-video model, accept multiple `--reference-image` flags, so your two photos go in as two references. Inside the prompt, Claude points at references with labels such as `@Image1`, `@Audio1` and `@Video1`. One of the skill's example prompts uses two image labels: it edits `@Image1` and asks for "Sneakers matching @Image2 visible at the bottom of the frame."